**Tallying batch failures by kind**

*After a big Claude API Message Batch I'd like counts of failures grouped by what went wrong. Ruby SDK. Which field do I group on?*

Pick out the entries whose result type is `:errored`, then read the kind of error two levels down, at `result.error.error.type`. The doubled `error` is intentional.

```ruby
counts = Hash.new(0)
client.messages.batches.results_streaming(batch.id).each do |entry|
  result = entry.result
  next unless result.type == :errored
  puts "[#{entry.custom_id}] #{result.error.error.type}"
  counts[result.error.error.type] += 1
end
```

Printing `entry.custom_id` shows which request each failure belongs to, since entries come back in any order. This tally leaves out `:canceled` and `:expired` entries, which are separate result types, as well as refused or cut-off replies, which the Claude Ruby SDK reports as `:succeeded`.